**How do I get back to the cloud provider version of Claude Desktop after signing in to Claude Enterprise?**

This works only if your IT team kept the cloud provider available during the migration. If so, choose **Log out** from the account menu, quit Claude, and open it again. Sign in to your cloud provider if Claude asks you to.

Claude Desktop opens with the cloud provider any time you start it while logged out of Claude Enterprise. Switching doesn't cost you anything on the Enterprise side, because your Claude Enterprise work is kept for when you return. That work stays in Claude Enterprise, however, and won't appear in the cloud provider setup, known as Claude (third-party).